Reviewing a stranger's pull request means running a stranger's scripts, and Ingrid, who maintains an open-source library, has Claude Code do that with Bash sandboxing on. She wonders whether a bad script could leave something behind that acts later.

It could, through git's own data. A sandboxed command can write to parts of the repository's `.git` folder. If it plants malicious files there, git may write files or run programs outside the sandbox the next time Ingrid, Claude Code, or CI runs git.

Claude Code offers two ways to lower this risk. She can use auto mode, a permission mode, together with the regular permissions sandbox mode. Alternatively, she can block writes to the `.git` folder, accepting that git commands that write, such as `git commit`, then fail inside the sandbox. In a linked worktree, she blocks the main repository's `.git` folder.